"Start here" is the heading under which Claude Academy's Claude for higher education collection lists its three entry courses. AI Fluency for educators serves faculty, instructional designers, and education leaders. AI Fluency for students covers learning, career planning, and academic success. Claude 101 teaches the use of Claude for everyday work, from a first conversation through projects, artifacts, skills, and connected tools.